**What's `documents-reader-mcp.md` for?**

It defines the reader agent used by the Contract Reasoning skill in the Claude for Healthcare plugin, and it lives at `agents/documents-reader-mcp.md`. The agent has two jobs. First, it rescues the documents that the direct sweep couldn't finish, the direct sweep being the toolless `claude -p` extractions that `sweep.mjs` runs. Second, on surfaces that have no `claude` CLI, it performs the whole sweep itself.

Because it processes untrusted contract text, it is granted exactly five engine tools: `find` and `coverage`, which are its only writes, plus `doc_search`, `doc_text` and `shard_prompt`.